Priya is a platform engineer whose team defines its servers and networks in code instead of setting them up by hand. She already works with Claude, and she wants to know whether Claude can be connected to the tooling her team uses for that infrastructure code.

The Claude plugin marketplace on claude.com has a plugin called Terraform that addresses this. It is built around the Terraform MCP Server. According to its listing, the server "provides seamless integration with Terraform ecosystem, enabling advanced automation and interaction capabilities for Infrastructure as Code (IaC) development." Infrastructure as Code, abbreviated IaC, is the approach that Priya's team follows.

To look at it, Priya opens the listing at https://claude.com/marketplace/plugins/terraform. The page offers an install option and a "View source" link to the plugin's source.